# Admin Runbook: Reviewing What Lives on Anthropic's Servers

Some parts of Claude Managed Agents (beta, header `managed-agents-2026-04-01`) run on Anthropic's servers and not in the sandbox, yet your settings still govern them. This runbook covers two of them: the web tools and session history.

## Web tools
1. Open your organization's web search and web fetch settings in the Claude Console. They limit `web_search` and `web_fetch`.
2. Review the domain list that each tool carries.
3. For every cloud environment with `limited` networking, review the allowed hosts. Those hosts apply to both web tools even though neither tool runs inside the sandbox.
4. Remember the built-in rule for `web_fetch`: a URL that has not yet appeared in the session will not be opened.

## Session history
1. List the API keys for the workspace.
2. List the people who hold the Developer or Admin role in the Claude Console. Keys and roles are two of the three limits on session history.
3. Delete sessions you no longer need. Deletion is the third limit, and history stays on Anthropic's servers until it happens.
4. Note the retention status. Sessions are stateful, so Managed Agents is not eligible for zero data retention (ZDR). Self-hosted Managed Agents under Legacy ZDR is the sole exception.

## What this review cannot guarantee
Tight domain lists and host lists lower the chance of data getting out, but they do not eliminate it. An agent can still copy data it is allowed to read into its reply or into tool output, a path that needs no outside host. If some data must never leave the sandbox, keep it out of the sandbox altogether.